A dental-office software team wants Claude to copy appointment details out of an old desktop scheduler that has no API, by looking at the screen and clicking the way a receptionist would. On Claude Platform, the computer use tool fits this job: it gives Claude screenshot, mouse and keyboard control of a desktop that the application hosts.

Enabling it takes one entry in the `tools` array of a Messages API request. In Python:

```python
client = anthropic.Anthropic()

response = client.messages.create(
    model="claude-opus-5-6",
    max_tokens=1024,
    tools=[{"type": "computer_toolset_20260801"}],
    messages=[{"role": "user", "content": "Open the scheduler and show today's appointments."}],
)
```

No beta header goes with `computer_toolset_20260801`. That one entry exposes 17 member tools, including `screenshot`, `left_click`, `type` and `zoom`, and the team's own code carries out each call that Claude makes.